Text beyond the 4,000th character may never appear, and whatever does appear is rendered as one plain-text paragraph. A remote MCP server writing instructions for a person in a Claude chat conversation should plan for both behaviors and not depend on multi-paragraph layout. The value affected is `message`, in requests made through MCP elicitation, the specification 2026-07-28 feature that lets a server ask for input by form or link mid tool call.